**Memo: why our break alert will not be built on a response header**

To the platform team, on the proposal to alert whenever a Claude Messages API response carries `anthropic-thinking-prefix-mismatch`.

Our agent runs on Claude Mythos 5.2, a model with preserved thinking: a replayed `thinking` block fails its check if the system prompt, tools or messages before it changed. The header does diagnose such failures, but it has four limits.

- Anthropic has not published it, and it may change or stop without notice.
- It accompanies only some of the responses that report a drop or a 400 in `error` mode.
- Streamed responses can miss it, and a partner cloud's proxy is not guaranteed to forward it.
- Its detail covers only blocks that our own organization created. For any other block it states the bare fact of a mismatch.

When it does arrive, we log two fields as hints. `pattern` describes the shape of the edit in the vocabulary of the request-diff script `prefix_diff.py`, and `changed_validated` gives the first changed path in the request.

The alert itself should come from `prefix_diff.py` run over consecutive requests, because that comparison depends only on what we sent. For confirmation we rank the response signals this way: first the `input_transformations` body field, which is the contract under the beta header `thinking-binding-controls-2026-08-01`; second the header; third the 400 text.

That third signal helps workers that cannot read headers. With `prefix_mismatch_behavior` set to `"error"`, the 400 message states the same diagnosis in words and usually ends by naming the first changed path, such as `messages.2`. The closing sentence varies with the edit and is sometimes absent.